**Where the model is chosen in Claude Managed Agents, and which models qualify**

In Claude Managed Agents, the model belongs to the agent. An agent is the reusable definition that combines a model with a system prompt, tools, MCP servers and skills. It is created once, and sessions (running instances that each perform a task) refer to it by ID. Picking a model is therefore part of defining the agent.

Twenty models are supported, and they can be learned by version number.

**The 5-series** spans all five families:

- Version 5: `claude-fable-5`, `claude-mythos-5`, `claude-opus-5` and `claude-sonnet-5`
- Version 5-1: `claude-fable-5-1` and `claude-mythos-5-1`
- Version 5-2: `claude-fable-5-2` and `claude-mythos-5-2`
- Version 5-5: `claude-opus-5-5`, `claude-sonnet-5-5` and `claude-haiku-5-5`
- Version 5-6: `claude-opus-5-6` and `claude-sonnet-5-6`

**The 4-series** covers Opus, Sonnet and Haiku only:

- `claude-opus-4-8` and `claude-opus-4-7`
- `claude-opus-4-6` and `claude-sonnet-4-6`
- `claude-opus-4-5-20251101` and `claude-haiku-4-5-20251001`, the only two identifiers with a date suffix

**One identifier has no version number:** `claude-mythos-preview`.

Counted by family, that makes seven Opus models, four Sonnet, four Mythos, three Fable and two Haiku. Fable and Mythos share the 5-1 and 5-2 versions, Opus and Sonnet share 5-6, and Haiku joins the 5-series only at 5-5.

Whichever model an agent uses, Claude Managed Agents itself has beta status. Its beta header value is `managed-agents-2026-04-01`. The SDK and the `ant` CLI set it automatically, while raw HTTP requests send `anthropic-beta: managed-agents-2026-04-01`, unless the specific feature being called has different header instructions.